If a Zoom App already has a backend, the Zoom plugin's guide to Collaborate mode recommends letting that server hold the authoritative state; in its words, "Server is the source of truth." Each frontend uses the meeting UUID as `roomId` in a `join-room` event, emits `state-update` with a key and value, and listens for the same event name to apply others' changes. This arrangement is the server relay pattern, built on Socket.io:

```javascript
const socket = io('https://your-server.com');
const meetingUUID = await zoomSdk.getMeetingUUID();
socket.emit('join-room', { roomId: meetingUUID.meetingUUID });

// Send state changes
function updateState(key, value) {
  socket.emit('state-update', { key, value });
}

// Receive state changes
socket.on('state-update', ({ key, value }) => {
  applyStateChange(key, value);
});
```